A regional newsroom's headline assistant runs on Claude Sonnet 5.5 with up-front reasoning switched off for speed. The editor assumes that upgrading to Claude Sonnet 5.6 is a pure swap, because finance confirmed the bill rate stays put.

Finance is right: both models cost $2 / $10 per million input / output tokens, with a 1M context window and 128K max output. Three other things change.

Thinking comes first. On Claude Sonnet 5.5, adaptive thinking (the model choosing how much to think) can have its up-front portion turned off; on Claude Sonnet 5.6 adaptive thinking is always on. Second, the effort parameter that steers thinking defaults to `high` on the Claude API for Claude Sonnet 5.5 and to `medium` for Claude Sonnet 5.6. Third, the reliable knowledge cutoff moves from June 2026 to October 2026. The headline tool's speed setup needs retesting.